To tell whether a live event was already present in a Claude Managed Agents session's history, reconnecting PHP code needs a record of IDs. It builds one by looping over `$client->beta->sessions->events->list($session->id)->pagingEachItem()` (a beta namespace call) and running `$seenEventIds[$event->id] = true` for each past event. While iterating the previously opened stream, known IDs are skipped, and unknown IDs are added before the event is processed. The check that does the skipping is `isset($seenEventIds[$event->id])`.

```php
foreach ($stream as $event) {
    if (isset($seenEventIds[$event->id])) {
        continue;
    }
    $seenEventIds[$event->id] = true;
    // process the new event here
}
```